**Q: When I confirm or reject a rule in the code-modernization review deck, I assume it updates `BUSINESS_RULES.md` with my decision?**

A: It does not. In the code-modernization plugin for Claude Code, `BUSINESS_RULES.md` is written by an agent, and the rule review deck never edits it. The deck, which pages through business rule cards above the prompt, writes your verdicts to two separate files: `analysis/<system>/RULE_REVIEWS.json` and a readable `RULE_REVIEWS.md`. The readable file uses these columns:

```
Rule | Verdict | When | Title | Note
```

To see what a reviewer decided about a rule, and when, open `RULE_REVIEWS.md`. The text of `BUSINESS_RULES.md` stays as the agent wrote it.